The Evaluate feature in the Anthropic Console, as Anthropic described it on July 9, 2024, accepts test cases from three routes. Users can add them manually, import them from a CSV file, or ask Claude to auto-generate them with the "Generate Test Case" feature. Once the test cases exist, users can modify them as needed and then run all of them in one click.